"Fast," the comparative latency label of Claude Sonnet 5.6, is a relative rating and not a measured response time. It places the model against the current Claude lineup, in which Claude Haiku 5.5 is Fastest while Claude Opus 5.6 and Claude Fable 5.2 are Moderate. The latency that a request actually sees depends on prompt length, output length, and thinking effort.